**`reason: "worker_restart"` and the hook timeout notice**

`reason: "worker_restart"` was added to `task_notification` messages in version 0.3.273 of the TypeScript Claude Agent SDK. It marks a background task that was stopped by a worker process restart. Version 0.3.273 also introduced a one-line transcript notice that appears when the SDK host's `Stop` or `SessionStart` hook callback times out. The notice is shown once, until the host answers again.